**Breakout rooms across Zoom's SDKs**

A breakout room is a smaller group that a host splits off from a Zoom meeting. The Zoom plugin, kept at `partner-built/zoom-plugin` in Anthropic's knowledge-work-plugins GitHub repository, is a Claude plugin for planning, building and debugging Zoom integrations. Its meeting-sdk skill contains a Breakout Rooms reference, which covers the SDK APIs for creating, managing and controlling these rooms.

Support depends on the platform. The reference rates five SDKs as fully supported, although they expose the feature in different ways. The Web SDK offers a complete API. The iOS and Android SDKs work through Creator and Admin helpers, and the Windows and macOS SDKs use a Controller interface. The Linux SDK is rated limited, with basic functionality only.

The Video SDK stands apart from all of these. It has no native breakout rooms, a point that the reference marks as important. Its alternative is a concept called "Subsessions", which requires manual session management.

On iOS, the helper pattern divides the work between two objects, and both come from the meeting service:

```objc
#import <MobileRTC/MobileRTC.h>

MobileRTCMeetingService *meetingService = [[MobileRTC sharedRTC] getMeetingService];
MobileRTCBOCreator *boCreator = [meetingService getCreatorHelper];
MobileRTCBOAdmin *boAdmin = [meetingService getAdminHelper];
```

The first statement after the import obtains the `MobileRTCMeetingService` from the shared `MobileRTC` instance. Calling `getCreatorHelper` on that service returns a `MobileRTCBOCreator`, the object used for creating rooms. Calling `getAdminHelper` returns a `MobileRTCBOAdmin`, which is used for managing them.